A technical writer is drafting a glossary for her company's internal engineering wiki. While reading through Anthropic's API paths, she keeps meeting the word "remote" next to "sessions" and wonders whether it describes employees working from home.

It describes where the session runs. In Anthropic's Compliance API, a remote session is a Cowork session that runs in an Anthropic-managed cloud environment. Her glossary entry therefore needs both parts of the definition: the product is Cowork, and the place of execution is a cloud environment that Anthropic manages.

She can also point readers to the two paths where the term appears:

```
GET /v1/compliance/apps/sessions/remote
GET /v1/compliance/apps/sessions/remote/{claude_remote_session_id}/messages
```

The first lists remote sessions, and the second retrieves the transcript of one remote session.